An engineer supporting a banking team notices that slide code can run without errors while the slide itself looks wrong. He asks how the problem is caught. The fsi-strip-profile skill, part of the investment-banking plugin in Anthropic's anthropics/financial-services repository, makes it mandatory to convert every slide of a strip profile (a company profile for pitch books) into an image so Claude can verify it visually. Two commands do the conversion:

```bash
soffice --headless --convert-to pdf presentation.pptx
pdftoppm -jpeg -r 150 -f 1 -l 1 presentation.pdf slide
```

The first turns `presentation.pptx` into a PDF. The second renders the first page of `presentation.pdf` as a JPEG. That rendered image is what gets examined before the work proceeds.